**My recomputed hash is wrong. I kept `workspace_uuid` and the leaf index in the JSON since the feed returned them. Is that the bug?**

Very likely. When you rebuild a leaf for the Access Transparency transparency log (beta), only the fields of the leaf version you are rebuilding go into the canonical JSON. Whatever else the Activity Feed serves is ignored. These two keys from a served `anthropic_access` event both drop out:

```json
"workspace_uuid": "b6ce2143-1083-d4a7-247c-17530f55a076",
"transparency_log_leaf_index": 17
```

Watch the near-identical names: `workspace_id` and `organization_uuid` are required leaf fields, while `workspace_uuid` is not part of version `0x01` or `0x02`. The index is assigned when the event is appended to the log, so it points to the leaf without being part of it.